A landscaping quote app in Europe stores its per-job agent allowance as the float `5.0`, labelled in euros. The developer formats it as `"5.00"`, and the request to create the run is rejected.

Two things need fixing for a Claude Managed Agents session budget, the spend cap set at session creation. First, `max_list_cost.amount` is in minor currency units (cents), written as an integer string greater than 0 with no leading zeros. So `"500"` is $5, `"2500"` is $25.00 and `"50"` is fifty cents. It is a string rather than a number so that no float rounding is ever applied, and decimal forms such as `"25.00"` are rejected. Second, `max_list_cost.currency` is an uppercase ISO-4217 code, and `USD` is the only supported currency.

A five-dollar cap in the Python SDK looks like this:

```python
budget={
    "type": "limit",
    "max_list_cost": {"amount": "500", "currency": "USD"},  # $5
}
```